Dana, a freelance analyst, wants a client to see how she and Claude reached a sales forecast. The chat includes an uploaded spreadsheet, data pulled in through a connector and a chart that Claude built as an artifact. She wants to know what the client will actually get.

Inviting the client by email creates a snapshot, a view of the Claude chat at the moment of sharing. The client sees every message up to that point, artifacts included, along with Dana's name as the person who shared it.

The client won't see the spreadsheet, since attached files are hidden unless the sharing was done within the sharer's organization. Raw data from connectors or MCP tool calls is also left out, and only Claude's final responses appear. If the client needs the spreadsheet, Dana has to send it separately.